Unsure which client Claude is currently working for, a class action lawyer goes hunting through the configuration folder for some settings file that stores the selection. She finds none.

There is none to find. In Anthropic's `litigation-legal` plugin, the active matter, meaning the client or engagement workspace currently selected, is recorded in one place: the `Active matter:` line under `## Matter workspaces` in the practice-level CLAUDE.md. The `matter-workspace` skill calls that line the single source of truth and says there is no separate state file.

To check, she opens her practice profile and reads the line:

```
~/.claude/plugins/config/claude-for-legal/litigation-legal/CLAUDE.md
```

To change it, she runs `/litigation-legal:matter-workspace switch <slug>` with the matter's short hyphenated name. Switching a matter edits that same line.